`max_uses`, `max_tokens` and `caching` are optional parameters of the advisor tool, the Claude Messages API beta through which an executor model consults an advisor model during generation. Each has a default:

| Parameter | Default |
| --- | --- |
| `max_uses` | unlimited advisor calls |
| `max_tokens` | the advisor model's own output cap |
| `caching` | `null`, so the advisor's transcript is not prompt-cached |

Managed Agents configures the advisor differently, through `advisor` in the agent's `multiagent` block, and offers neither `max_uses` nor `max_tokens`.